**`/.well-known/openid-configuration` under a customer issuer**

`/.well-known/openid-configuration` is the document an authorization server reads to locate signing keys for a workload authorization grant, the JWT that identifies a Claude Managed Agents agent (beta, available by request). It lives under the customer issuer, the Anthropic URL in the grant's `iss` claim. Read it only after `iss` has matched a customer issuer you stored. Then confirm that the document's `issuer` equals that URL, and fetch the keys from its `jwks_uri`.